Claude Code's self-update runs npm without `sudo`. Forcing a global npm command through with `sudo` therefore leaves automatic updates failing just as the plain command did. This matters while repairing an npm 12 install of Claude Code: if the npm update, or the reinstall command `npm install -g @anthropic-ai/claude-code@latest`, is refused, move to the native installer instead of retrying with `sudo`. The error code to watch for in either step is `EACCES`.